An analyst has Claude write a weekly report file in a Claude Code cloud session and wants a footer linking back to the run. He tried appending the raw value of `CLAUDE_CODE_REMOTE_SESSION_ID`, the variable holding the session's ID, to a claude.ai address, but that isn't the form the link takes.

The variable's value starts with `cse_`, while the transcript URL expects the prefix `session_`. For anything other than a commit or PR, such as a report file or a Slack message Claude posts, he has Claude run this command and use its output:

```bash
echo "https://claude.ai/code/${CLAUDE_CODE_REMOTE_SESSION_ID/#cse_/session_}"
```

The command converts the prefix and prints the full link. Cloud sessions are available on Pro, Max, Ultra, and Team plans, and on Enterprise seats that include Claude Code.